**Our handbook was rewritten since the incident. I assume the employment-legal HR investigation checklist wants the old policy, not the current one. Right?**

Yes. The HR sources checklist in the internal-investigation skill of Anthropic's claude-for-legal employment-legal plugin asks for the relevant policies in the version that applied when the conduct allegedly happened. Organizational information is pinned to the same time. Items 8 and 9 read:

```yaml
  - id: 8
    source: "Relevant policies — harassment, code of conduct, reporting
             procedures (version in effect at time of alleged conduct)"
    status: open
    notes: ""
  - id: 9
    source: "Org chart and reporting relationships at time of alleged conduct"
    status: open
    notes: ""
```

If the harassment policy, code of conduct, reporting procedures or reporting lines have changed since then, the checklist points to the earlier versions.